**Reply to a teammate: "Which endpoint downloads the agent's directory?"**

Hi Priya,

There isn't one. In self-hosted Claude Managed Agents, the agent keeps its files in the working directory of its sandbox, and no API serves that directory. The way to reach your report depends on what runs the sandbox.

If the session runs on Kubernetes or Docker Compose, the directory is `/workspace`. You supply files by attaching Git repositories to the session, and you get results back by having the agent upload them or run `git push`. On those two platforms the Files API is also an option: it attaches files to a session and downloads the session's outputs.

If you start a worker yourself, timing matters. Place your spreadsheet in the working directory first and send the message second. The report will be in that same directory for you to read afterward.

If you start a container for each session, stage the session's files in a directory and mount that directory as the working directory. Pick up the report after the container exits.

You also mentioned that you aren't sure whether your login has access. Self-hosted Claude Managed Agents is something you request through the Anthropic account team. When a Claude Console organization that you belong to already has access, you only need to sign in to the Claude Console at https://platform.claude.com and switch to that organization.

Tell me which of the three setups you have, and I'll look at your upload step.

Marek